Writing `"25"` when you mean twenty-five dollars caps a Claude Managed Agents session (beta `managed-agents-2026-04-01`) at 25 cents. Session spend caps are stated in cents, so $25.00 becomes `"2500"` and $40.00 becomes `"4000"`. The value also needs its quotation marks, since it is an integer sent as a string. The field that follows these conventions is `max_list_cost.amount`, inside the session's `budget`:

```json
"budget": { "type": "limit", "max_list_cost": { "amount": "2500", "currency": "USD" } }
```